# Runbook: switching the advisor off in a live conversation

Use this procedure when an operator flag or your own call counter says that a running Messages API conversation should stop using the advisor tool (beta, type `advisor_20260301`), the tool that lets an executor model consult a stronger advisor model. The tool has no conversation-wide cap, so a ceiling across turns is enforced by counting calls in the client and removing the tool once the count is reached.

1. **Look for an unfinished call.** Inspect the latest assistant content. An advisor `server_tool_use` block that lacks a matching `advisor_tool_result` is still pending. Postpone the switch-off until it has run: resuming without the tool returns a 400 `invalid_request_error`, as there is no definition to execute the block against.
2. **Look for thinking blocks.** Removing the tool edits `tools`, which invalidates thinking blocks in the history and can cause a 400 error if the executor model runs the prefix check. To continue, set `thinking.block_binding.prefix_mismatch_behavior` to `"drop_block"` and add the `thinking-binding-controls-2026-08-01` header, which this beta setting requires. The API then discards those thinking blocks.
3. **Delete the advisor entry from `tools`.** The model cannot call the advisor in a request that omits it.
4. **Leave the history alone.** The API accepts and keeps earlier `advisor_tool_result` blocks, so there is nothing to strip.
5. **Keep sending `advisor-tool-2026-03-01`.** The API needs this header to accept the old advisor blocks. It does not extend to thinking blocks, so it cannot replace step 2.
6. **Persist the step 2 setting.** `"drop_block"` belongs on the request that removes the tool and on each request after it in this conversation.